**Q: Surely production RAG systems all use the fancy meaning-aware splitting? Fixed-size chunks seem like a tutorial toy.**

Fixed-size chunks are far from a toy. Size-based chunking with overlap is often the go-to choice in production RAG (Retrieval Augmented Generation) pipelines. The method divides text into equal-length strings, and each chunk shares some characters with its neighbors. It earns that place because it is simple, reliable and works with any document type. It may not give perfect results, but it consistently produces reasonable chunks that won't break your pipeline. The meaning-aware option, semantic-based chunking, produces the most relevant chunks but is computationally expensive and more complex to implement, so weigh those costs when building on the Claude API.